Autocomplete offers nothing for Claude Sonnet 5.6 in the editor of a developer who builds a fitness-plan generator. She prefers the SDK's named constants to typed strings and wonders whether the upgrade has to start somewhere else.

The missing constant points to an outdated SDK, and updating to the latest version of the SDK provides it. The migration itself begins with replacing the old model ID with the Claude Sonnet 5.6 ID for the platform in use. Old IDs to look for include `claude-sonnet-5-5`, `claude-sonnet-5`, `claude-sonnet-4-6`, `claude-sonnet-4-5`, `claude-sonnet-4-20250514`, `claude-haiku-5-5` and `claude-haiku-4-5`.

On the Claude API, the replacement is `claude-sonnet-5-6`, shown here as a string in the Python SDK:

```python
client = anthropic.Anthropic()

response = client.messages.create(
    model="claude-sonnet-5-6",
    max_tokens=4096,
    messages=[{"role": "user", "content": "Draft a beginner running plan"}],
)
```